File checkpointing in the Claude Agent SDK, the feature that backs up files so an app can rewind them, treats two kinds of delegated work differently. Edits made by subagents aren't tracked, so a rewind can't be relied on to reverse them. Edits that come from a skill configured with `context: fork` are tracked, provided the skill is running in the foreground.